Rebecca is adding a "what was looked up" panel to her event-planning app. She loops over responses one by one, and occasionally a web search shows no result. It happens when her own calendar function was called in the same turn.

Claude for Foundation Models, the beta Swift package for Apple's Foundation Models framework on the OS 27 betas, offers a conversation-wide view:

```swift
let activities = session.transcript.claudeServerToolActivities
```

This property lists every server-side tool round-trip in the conversation. Server-side tools are web search, web fetch, and code execution, which run on Anthropic's infrastructure. It also pairs a call with a result that only arrived in a later response, which happens when one of the app's own client-side tools was called alongside the search. Looking within one response entry fills in a call's `outcome` when the result arrives in that same response, so Rebecca's panel should read from the transcript-level list.